Two things Claude can produce in its code environment are treated differently when they land in a claude.ai project: a saved file such as a spreadsheet is covered by screening, while a project document written there is not. Also covered are documents saved by a member and those written by Cowork or Claude Code on the member's computer under the member's signed-in account. Screening can't be relied on in the new version of projects. The mechanism is the Inference hooks file check (Claude Enterprise beta), in which an AI security server allows or denies the item.